**The Runners view in the Activity tab**

The **Runners** view shows whether a supervisor keeps restarting a runner in a Claude Code self-hosted environment. To reach it, open the environment on the **Cloud environments** page at claude.ai/admin-settings/cloud-environments, select **Activity**, and then select **Runners**. If new runners keep appearing and none of them picks up work, the supervisor, meaning the tool that relaunches the runner process after it exits, is restarting the runner. Self-hosted environments run cloud sessions on your own infrastructure and are in public beta on Team and Enterprise plans.